**Q: Quick one. For an MCP server in TypeScript, should I chain `.then()` on my axios calls or use async/await?**

Use async/await. The Node/TypeScript MCP Server Implementation Guide in the mcp-builder skill of Anthropic's anthropics/skills repository says to always use async/await for network requests and I/O operations. It labels promise chains as the bad pattern and calls them "Harder to read and maintain."

```typescript
// Good: Async network request
async function fetchData(resourceId: string): Promise<ResourceData> {
  const response = await axios.get(`${API_URL}/resource/${resourceId}`);
  return response.data;
}

// Bad: Promise chains
function fetchData(resourceId: string): Promise<ResourceData> {
  return axios.get(`${API_URL}/resource/${resourceId}`)
    .then(response => response.data);
}
```

That guide covers v1 of the TypeScript SDK, `@modelcontextprotocol/sdk`, and is meant only for projects that already depend on v1. New servers are directed to the v2 guide.